The Admin API is one of three ways to manage workspaces on Claude Platform on AWS. It can create, update and archive them. The AWS Console supports the same three operations, and so does the Claude Console, on the condition that the person using it has the Admin role. That role requirement is stated for the Claude Console route. Opening the Claude Console also requires the IAM action `aws-external-anthropic:AssumeConsole`.